After running a weather lookup that the assistant asked for, Kenji pastes the answer into an ordinary text message beginning "Here is what the function said." He suspects there is a proper envelope for it.

In Model Context Protocol (MCP) sampling, that envelope is `ToolResultContent`, the result of a tool use that the user side provides back to the assistant. It requires `type` set to `"tool_result"`, a `toolUseId` matching the earlier tool use, and a `content` array. The fields `structuredContent`, `isError` and `_meta` are optional.

```json
{
  "type": "tool_result",
  "toolUseId": "call_abc123",
  "content": [
    {
      "type": "text",
      "text": "Weather in Paris: 18°C, partly cloudy"
    }
  ]
}
```

Kenji places this block in the `content` of a `user` message. As of protocol version 2026-07-28, `ToolResultContent` is deprecated (SEP-2577), and it remains in the specification for at least twelve months.